Creating the key in AWS went smoothly and so did adding its ARN, yet a developer at a used-bookstore marketplace got a KMS access error at the moment she tried to put the key on the workspace for the pricing assistant. She wonders why nothing complained earlier.

With customer-managed encryption keys (CMEK) on Claude Platform on AWS, attaching is the step that tests the key. It makes one encrypt call and one decrypt call, so a problem in the key policy shows up at that point.

The policy is worth rereading: if it lists workspaces in the `StringEquals` entry, this workspace's compartment ID belongs there, and `aws:SourceAccount` shouldn't be added. Once the key is attached and takes effect, AWS CloudTrail records the calls made to it.